A finance manager inherits a forecasting spreadsheet from a colleague who left. The balance sheet doesn't balance, she suspects that typed-in numbers have replaced some formulas, and one tab of raw data is a mess.

Two skills in the financial-analysis plugin of Anthropic's Claude for Financial Services address these problems. The audit-xls skill audits Excel models through formula tracing, hardcode detection and balance checks. Its slash command doesn't match its name, so she has to type this:

```
/debug-model
```

For the messy tab, the clean-data-xls skill normalizes and cleans tabular data in Excel. It has no slash command. Skills in this repository are methods that Claude draws on automatically when they are relevant, whereas commands are triggered explicitly. She remains responsible for verifying whatever either skill produces.